**Workspace region** and **Workspace ID** are the two connection fields that Claude Desktop on 3P requires for Claude Platform on AWS under all four methods: AWS sign-in, AWS profile, API key and helper script. **Workspace region** sets the key `inferenceAnthropicAwsRegion` and holds the workspace's AWS region, such as `us-west-2`. **Workspace ID** sets `inferenceAnthropicAwsWorkspaceId` and holds the ID that starts with `wrkspc_`. Both values appear in the AWS Console under **Claude Platform on AWS > Workspaces**.